**Q: Done experimenting with the claude-cookbooks research agent on Modal. How do I clean up so I'm not paying for leftovers?**

Run the teardown script that ships with the Modal tier in Anthropic's claude-cookbooks repository:

```bash
python hosting/modal/teardown.py
```

It stops the sandboxes and removes the volume, so that you aren't billed for idle resources. The volume is the `modal.Volume` that the deploy script, `modal_app.py`, mounts at `/data` by default, and it is what lets session transcripts survive sandbox restarts. Teardown therefore goes further than stopping the agent: it also removes the storage that holds those transcripts.